**Audio, video and transcript streams in Zoom RTMS compared**

Zoom RTMS (Realtime Media Streams) delivers live meeting media over WebSocket, and each media type calls for different handling. The comparison below draws on the example code in the Zoom plugin in Anthropic's `knowledge-work-plugins` repository.

| | Audio | Video | Transcript |
|---|---|---|---|
| Format | PCM 16-bit | H.264 | JSON |
| Listed use | Transcription, analysis | Visual AI, recording | Real-time captions |
| Fields the example reads | `data` | `data`, `width`, `height`, `timestamp` | `text`, `speaker_id`, `timestamp`, `is_final` |

Audio and video share a first step: both examples turn base64 data into bytes with `Buffer.from(message.data, 'base64')`. From there they part. The audio example treats the bytes as PCM 16-bit, 16kHz, mono and hands them to a transcription service, with OpenAI Whisper and Deepgram named as examples. The call passes `sampleRate: 16000`, `channels: 1` and `format: 'pcm_s16le'`.

Video needs an extra stage. The frames are H.264-encoded, so they have to be decoded first, which requires ffmpeg or similar. Only the decoded frame goes to AI processing such as face detection or emotion analysis, along with the width, height and timestamp from the message.

Transcript messages come from Zoom's built-in transcript stream and already contain text. The example branches on `is_final`. A final segment is saved with its speaker, text and timestamp, and it can optionally be analyzed with AI, for instance to extract action items. A partial segment only updates the live caption in real time.